`web_fetch` is the name of a stable Claude Platform tool that gives Claude the complete content of a webpage or PDF document at a specified URL. The retrieved material is added to Claude's context as live web content. This Python SDK request on the Messages API asks `claude-opus-5-6` to read one page:

```python
import anthropic

client = anthropic.Anthropic()

response = client.messages.create(
    model="claude-opus-5-6",
    max_tokens=4096,
    messages=[
        {
            "role": "user",
            "content": "Read https://example.com/changelog and list what changed.",
        }
    ],
    tools=[{"type": "web_fetch_20260318", "name": "web_fetch"}],
)
print(response)
```